A data engineer at a hotel group has a nightly pipeline that broke after someone changed a bookings table, and she also has a new reporting application to ship. She wants coding help that takes account of how her company's tables are laid out.

Her company's data is in Snowflake, the data and AI platform, so the relevant product is Snowflake CoCo. It is a coding assistant powered by Claude and built for the customer's own Snowflake environment. Snowflake's Claude Marketplace listing calls it "schema-aware", a schema being the structure of the tables in a database. The listing files CoCo under AI-assisted development and gives it three jobs for data pipelines and applications: writing them, debugging them and deploying them. Fixing the broken pipeline falls under debugging, while the reporting application involves writing and deployment.